Lindo AI's extension for Claude covers more than content creation. Its listing in the Claude marketplace says that users can also manage clients, assign websites, generate magic login links and allocate credits, "all without leaving the conversation." These four tasks sit alongside the creation of websites, pages and blog posts. Lindo AI is described there as a website builder platform for agencies.